**Is the self-hosted console read-only?**

*I figured the console on a self-hosted Claude Managed Agents server was just a log viewer, and that anything interactive meant going back to the `ant` CLI.*

It does more than display logs. After signing in with single sign-on, select **Sessions** in the sidebar and then select the session you want. That page updates as the agent works, and you can send the agent a message directly from it. The console can also create agents and start sessions. If you signed in through the release's mock sign-in provider on the Docker Compose development stack, keep to throwaway data, because that provider gives an administrator's token to anyone who reaches it.